Priya leads marketing for a pet supplies company. Each Monday the founder asks her the same things: what the ads are returning across all channels, which products really make money, and how long the cash will last. She would rather ask those questions in ordinary words and have a report arrive on schedule.

Finaloop, a plugin on the Claude marketplace, lists these topics among the things users can ask about in a Claude conversation. Its listing invites users to "Ask anything" and names sales and profits, blended ROAS (return on ad spend), true SKU margin (the margin on each stock-keeping unit, or individual product), cash runway and anomalies. The listing also says that users can build dashboards and schedule reports in plain English. For Priya, that would mean describing the dashboard and the Monday report in everyday sentences.